**Q: I have image.png sitting on my laptop and I'm writing Python. How do I turn it into something I can put in a message to Claude?**

Read the file in binary mode, base64-encode it, and decode the result into a string:

```python
import base64

with open("image.png", "rb") as f:
    image_bytes = base64.standard_b64encode(f.read()).decode("utf-8")
```

The `"rb"` mode reads raw bytes, `base64.standard_b64encode` encodes them, and `.decode("utf-8")` turns the encoded output into a string. That string becomes the `data` value in the image block of a Claude API user message:

```python
{
    "type": "image",
    "source": {
        "type": "base64",
        "media_type": "image/png",
        "data": image_bytes,
    }
}
```

Despite its name, `image_bytes` holds a string after the decode step.